**Decision guide: choosing an image source for Claude vision**

An `image` content block on the Claude API names its picture through a `source` of type `base64`, `url` or `file`. Three questions lead to the right one.

**Which platform serves the request?** Vision is stable on the Claude API, Amazon Bedrock, Amazon Bedrock (bedrock-runtime), Claude Platform on AWS, Microsoft Foundry, and Claude Models on Google Cloud in both its Anthropic managed and Google managed forms. Stable status does not mean that every source type is offered. If you call Claude through Amazon Bedrock, bedrock-runtime included, or through Claude Models on Google Cloud (Google managed), the choice is already made: only `base64`, an encoded image embedded in the request body, is available.

**Will the image be used more than once?** Choose `file` if so. Upload the image once to the Files API, keep the `file_id` that it returns, and reference that identifier in later messages. The same route is appropriate when you want to avoid encoding overhead. It is especially useful in multi-turn conversations and agentic workflows, because every request resends the whole conversation history. Base64 images in that history carry their full bytes on each turn, which can significantly raise request size and latency. Identifiers keep the payload small however many images pile up.

**Is the image already hosted online?** A `url` source can point to it directly. These two blocks form the `content` of a user message:

```python
[
    {
        "type": "image",
        "source": {
            "type": "url",
            "url": "https://platform.claude.com/docs/images/vision-example.jpg",
        },
    },
    {"type": "text", "text": "Describe this image."},
]
```

| Situation | Source type |
|---|---|
| Bedrock or Google managed platform | `base64` |
| Repeated use or long conversations | `file` |
| Image hosted online | `url` |
| Image embedded in the request | `base64` |